**Will a patch release switch API versions under me?**

*We want a bug-fix release of the Anthropic C# SDK, but I'm nervous. If Anthropic published a newer Claude API version in the meantime, does the patch start using it?*

It doesn't. The API version is tied to the SDK's major version: your requests use the one that was current when that major was released. Patch and minor upgrades leave the major number alone, so the API version stays where it is. Any 13.x release of the `Anthropic` package, for example, keeps using `2026-10-21`, which 13.0.0 introduced. Only a jump to a new major moves you. This covers the API version only. A minor release may still include certain backward-incompatible SDK changes, either to undocumented internals or ones not expected to affect most users.